A Model Context Protocol (MCP) client that wants to learn when a server's set of tools changes must opt in under protocol version 2026-07-28. It does this with a `subscriptions/listen` stream and a request for the `toolsListChanged` filter field. Without both, no such message is delivered, and the notification is optional for servers in any case. The message that arrives on the stream uses the method `notifications/tools/list_changed`, and its schema type is `ToolListChangedNotification`.